**Before I write retry logic around Claude's message threads: which continue failures does the SDK helper already deal with?**

Three error codes are covered: `thread_not_found`, `thread_already_continued`, and `thread_continue_in_flight`. A continue request is the short request in a message thread (beta, header `message-threads-2026-08-12`) that sends just the new messages plus the previous response's `id`. If one comes back with any of those three codes, the SDK thread helper performs a replay, meaning it sends the entire conversation in a fresh create request. It does this once. You don't need your own handler for these codes, but note that `thread_fingerprint_mismatch` and `thread_unsupported_request` aren't on the list and are passed to your code.